The house on Helen's books hasn't sold, and her arrangement with the owners runs out soon. They have agreed to give her more time if she lowers what she earns on the sale. Both changes need to be made in TurboOffice.

In the Turbooffice plugin for Claude, the agreement-terms skill fits this job, since it handles a deal's pricing and its agreement's period. On the pricing side, it moves a listing or a buy deal to another pricing plan and adjusts the deal's commission or a fee. On the timing side, it extends or shortens the listing or engagement period. Helen can ask Claude to extend the listing period and adjust the commission. Had the owners wanted a lower asking price for the house, that would fall to the plugin's deal skill, which changes a listing's list price.